Tabular review across hundreds of agreements is one part of the mergers and acquisitions (M&A) diligence that Claude can take on at scale. The rest includes pulling issues out of a data room, building disclosure schedules, drafting board consents, and keeping track of the closing checklist. The plugin behind this work has a modular setup for deals, board work, public company governance, and entity compliance. Anthropic's Claude for the legal industry guide names it Corporate Legal.